**`cost-optimize` flagged a mid-task cache-breaker in my Opus 5.5 harness. Is that relevant to my dropped thinking, or a different ticket?**

It is the same finding. A prefix edit, meaning a change to content already sent, that turns up in the `cost-optimize` audit for mid-task cache-breakers is also a preserved-thinking break: on Opus 5.5 it invalidates the `thinking` blocks that follow it.

Within `/claude-api`, `cost-optimize` is a sibling of `preserved-thinking-migration`, not a prerequisite, so you can start the thinking workflow without having run it. The link works in the other direction too. Most edits that invalidate thinking also restart the prompt cache, so a thinking fix usually shows up in the cache-hit numbers of `cost-optimize`.